**Q: I'm used to one chatbot, and now my company has a whole fleet of specialized Claude agents. Honestly I'm lost. How should I think about them?**

Slack's Chief Product Officer, Jaime DeLanghe, approaches this socially rather than technically. "I like to think that agents are kind of like coworkers," she told Anthropic, whose article on Slack acknowledges that a fleet can feel disorienting if your mental model is a one-on-one chatbot. Human teammates have roles and responsibilities, so agents should likewise have clear goals and focus areas. DeLanghe also ties an agent's role to its perceived value: "If the value of the agent feels mandated rather than very clearly felt and understood by the people using it, it's really hard to remember what the thing is for."